Two tools look for `claude-lock.json` differently in the anthropics/claude-quickstarts self-hosted sandbox demos. The scripts read only the lockfile that sits next to them, while `ant apply` walks up through parent directories and adopts one it finds there. Running `ant apply` for the first time from somewhere else, the repo root for example, leaves the lockfile in that location. Afterward the CLI reports `Everything is up to date` while `start.sh` complains of `no environment ID`.